**Q: I've used several Zoom Video SDK web events before. Which one reports changes to caption language or translation state, and what are its fields?**

That is `caption-status`, which reports caption status changes. The live transcription guide in the Zoom plugin, a partner-built Claude plugin in anthropics/knowledge-work-plugins, destructures five fields from its payload. `autoCaption` says whether auto-captioning is enabled, and `translationStarted` says whether translation is active. The other three concern language: `language` is the caption language's name, `lang` is the language code, and `sessionLanguage` is the session's transcription language.

```javascript
client.on('caption-status', (payload) => {
  const {
    autoCaption, language, lang,
    sessionLanguage, translationStarted,
  } = payload;

  console.log('Caption status:', payload);
});
```